**What's a good prompt for checking that my Claude setup really uses more than one tool, and what should I see when it works?**

Pick a request that takes two steps. The Claude Academy course on Claude with Google Cloud's Vertex AI tests its Python reminder system with this one: "Set a reminder for my doctors appointment. Its 177 days after Jan 1st, 2050."

The date has to be calculated first, and the reminder set afterward. In the course's run, Claude begins by explaining what it needs to do. It then calls `add_duration_to_datetime`, the date-arithmetic tool, to arrive at June 27, 2050. Finally it calls `set_reminder` with that date. That function is a placeholder in the course, so it prints "Setting the following reminder for 2050-06-27T00:00:00: Doctor's appointment" instead of setting a system reminder.